Why would a prototype fail faster than the production build? A ticketing company for community theaters built its seat-map agent first in TypeScript, then shipped a Python version. With the seating server unresponsive, the prototype reported a problem in about a minute, while production sat silent for more than five.

Both are self-hosted workers for Claude Managed Agents (beta), both wrap the seating server over MCP (Model Context Protocol), and neither MCP client has a timeout. In that case a backstop decides when the hung call becomes an error tool result, and the backstop depends on the SDK. TypeScript is rescued by the MCP SDK's default request timeout, after about a minute. Python, like Go, falls back on the worker's tool call limit, which fires after 325 seconds. Setting a timeout on the MCP client in each build removes the dependence on those differing defaults.